**Q: I assumed a general-purpose model only counts as "systemic risk" in the ai-governance-legal `/ai-inventory` skill if it crosses a compute threshold. Is compute the only test?**

No, the skill gives two routes. It describes GPAI (general-purpose AI) with systemic risk under the EU AI Act as having cumulative compute above 10^25 FLOPs, or as being designated by the Commission. Either one is enough in the skill's wording. Plain GPAI is defined without a compute figure: a model trained on broad data at scale, designed for generality, and capable of competently performing a wide range of distinct tasks. Both definitions carry the tag `[verify against current AI Act text — Article 51 and surrounding]`. In the inventory the two tiers are written `gpai` and `gpai_systemic`.